Both the instructions and the tool set can change while Claude's beta tool runner is looping, provided the model supports mid-conversation system messages and tool changes. For instructions, take over the message history and place a system message after that turn's tool results. For tools, create the runner with the `inline-tools-2026-09-15` beta on a platform that accepts it, then use the helpers: `AddTools()` and `RemoveTools()` in C# and Go, `addTool()` and `removeTool()` in Java, `addTools()` and `removeTools()` in PHP and TypeScript, or `add_tools()` and `remove_tools()` in Python.